**Version requirements for `disableRemotePreviewScripts`**

`disableRemotePreviewScripts`, the managed setting that stops scripts in HTML files opened in SSH or WSL sessions, needs Claude Desktop v5.1231.0 or later for the Browser pane and v7.37095.0 or later for the file pane. For versions before v5.1231.0, administrators also set `disableBrowserExternalNavigation` to stop scripts in the Browser pane's HTML previews. That second key turns off external browsing as well, and its effect on Cowork and chat should be checked before it is set.